**We want to skip a Claude tool call whenever a business rule says no, for example when an order is already closed. Will the SDK's automatic loop allow for that?**

That requirement is conditional execution, and it points to a manual tool-use loop. The tool runner, a beta helper in Anthropic's SDKs, runs tools when Claude calls them and takes care of the request/response cycle and conversation state. It fits applications where a requested tool can simply execute. In a manual loop, your own code handles the tool calls, the tool results and the conversation, which gives you control over what runs. Three needs call for the manual loop: human-in-the-loop approval, custom logging and conditional execution. If none of them applies, the tool runner saves you from writing that loop.